A build engineer named Tobias keeps a `guard.ps1` script in his repository and wants Claude Code to run it before tool calls on Windows. He wrapped the path in quotes, and now the hook, a command that Claude Code runs automatically at that point, fails with `PowerShell started no program`. PowerShell printed the quoted path rather than running the file.

One fix covers a `.ps1`, `.cmd`, or `.bat` file, and also a `.exe` whose path contains a variable:

* Set `"shell": "powershell"`.
* Put the `&` operator before the quoted path.
* Write environment variables in the form `$env:CLAUDE_PROJECT_DIR`.
* Leave `$HOME` as written.

```json
{
  "type": "command",
  "shell": "powershell",
  "command": "& \"$env:CLAUDE_PROJECT_DIR\\.claude\\hooks\\guard.ps1\""
}
```

Had the script lived in his home folder, the path would begin with plain `$HOME`.